**Q: We keep a whole folder of runbooks that we want to ship as one Claude skill. Writing a block per file sounds tedious. Is there a shortcut in the Anthropic Terraform provider?**

There is. The provider's documentation for the `anthropic_beta_skill` resource shows a `dynamic "file"` block that loops over `fileset(path.module, "runbooks/**")`, setting each file's `path` in the skill and its `source` on disk:

```terraform
resource "anthropic_beta_skill" "from_directory" {
  dynamic "file" {
    for_each = fileset(path.module, "runbooks/**")
    content {
      path   = file.value
      source = "${path.module}/${file.value}"
    }
  }
}
```

This publishes every file under `runbooks/`. That directory name is only the example, so substitute your own. Whichever directory you use, its name must match the `name` in its `SKILL.md`, which here is `runbooks/SKILL.md`.